Watching his container list during a test, Marco, a site reliability engineer, sees a container appear when an agent starts work and vanish about a minute after it finishes. He wants to know what it did and whether the exit is a crash.

In the self-hosted Docker demo of Anthropic's claude-quickstarts repository, that exit is intended. Each per-session container runs `ant beta:worker run`, which has four duties. It downloads the agent's skills. It serves the session's tools: `bash`, `read`, `write`, `edit`, `glob` and `grep`. It heartbeats the lease on the work item that the host claimed for the session. Finally, it exits 60 seconds after the session idles.

Marco can confirm this in the output of `start.sh`, which shows the container's log lines such as `downloaded skill ...` and `executing tool ...`, then `session idle after end_turn; stopping` before the container exits.